**Comparing `switch`, `none` and `close` in the employment-legal matter-workspace skill**

The matter-workspace skill, part of the `employment-legal` plugin in Anthropic's claude-for-legal repository, manages per-client workspaces called matters through five subcommands, with the argument hint `<new | list | switch | close | none> [slug]`. Two of them concern setup and overview: `new <slug>` creates a workspace, runs a short intake and writes `matter.md`, while `list` displays matters with status and an active flag. The other three differ in what they change.

| Command | Purpose | What changes |
|---|---|---|
| `/employment-legal:matter-workspace switch <slug>` | Set the active matter | Edits the `Active matter:` line |
| `/employment-legal:matter-workspace none` | Detach and work at practice level only | Sets that line to `none — practice-level context only` |
| `/employment-legal:matter-workspace close <slug>` | Archive a matter | Moves `matters/<slug>/` to `matters/_archived/<slug>/` and logs the close date in `history.md` |

Both `switch` and `none` act on one line. `Active matter:` sits under `## Matter workspaces` in the practice-level CLAUDE.md, and it is the single source of truth for which matter is active, with no separate state file.

`close` moves a folder but never deletes it. An archived matter is no longer active, yet it stays readable for retention and conflicts purposes.

All of the commands share one procedure. Claude is told to begin by reading `~/.claude/plugins/config/claude-for-legal/employment-legal/CLAUDE.md` and checking that the `## Matter workspaces` section is populated. It then chooses the subcommand from the first token of `$ARGUMENTS`, and must show the user what changed and confirm before it writes.